# Design note: trust boundaries in a Claude Code self-hosted environment

**Scope.** Our runners execute Claude Code cloud sessions in a self-hosted environment, a public beta feature of Team and Enterprise plans. This note records what runs without a person approving it and what constrains it.

**Tool calls.** Each work payload from Anthropic's control plane carries the session's tool list and permission rules. By default, routine calls including `Bash` are pre-approved, and in Accept edits mode most file edits in most cloud sessions need no confirmation. `Bash` network requests therefore run unattended on the default tool set, as they do in auto mode. The network boundary is what limits their reach.

*Decision:* pin auto mode only after session containers have default-deny egress and the remaining deployment hardening. The pin goes in the wrapper script or `command` hook, after `"$@"`, because the last `--permission-mode` wins:

```bash
exec "$CLAUDE_RUNNER_CLAUDE_BIN" "$@" --permission-mode auto
```

**Our hooks.** Hooks execute outside the Bash sandbox. The current `stop-hook-nudge.sh`, the reference Stop hook that prompts Claude to commit and push, avoids only some of the git features able to launch a program named in a checkout's git settings.

*Decision:* rely on session isolation and not on the sandbox alone.

**Supplied hooks.** The control plane can also supply Claude Code hooks, which the runner installs next to our configuration without overwriting it. Their scripts come from fixed constants in the control plane's own deployment, and no per-session or third-party input goes into them. They need Claude Code v2.1.229 or later (earlier runners ignore them) and `python3` in the image.

*Control:* managed settings still govern them. `disableAllHooks` stops them, and `allowManagedHooksOnly` does not count them among the categories it keeps loaded.